**Q: New to MCP. I connected a server to Claude Code and all its tools work except one with a really long name. Claude acts as if it doesn't exist. Is the server broken?**

Probably not; check the name's length first. What counts is the tool's full name, which takes a form such as `mcp__<server>__<tool>` and so includes the server name as well as the tool name. The Claude API accepts at most 128 characters for that full name.

When a name runs longer, Claude Code v2.1.292 or later leaves that tool out of the tools it sends to Claude. The server's other tools keep working, which is why only one seems to be missing. Shortening the server name or the tool name brings the full name under the limit.